**The X Ads - Automations.app plugin: scope and planning skills**

X Ads - Automations.app is a plugin listed on the Claude marketplace. It contains 12 skills for X Ads (Twitter Ads), and the listing describes them as read-only. Together they cover seven areas of advertising work: campaign planning, delivery, creative, audiences, conversion tracking, attribution and optimization.

Among the 12 skills, the listing names these:

- x-ads-attribution
- x-ads-audience-review
- x-ads-budget-pacing
- x-ads-campaign-plan
- x-ads-conversion-qa
- x-ads-creative-brief

Two of them deal with what a campaign should achieve and what its ads should say.

The first is x-ads-campaign-plan, which maps a business outcome to a measurable result. The measure depends on the goal. An awareness campaign is measured with CPM, the cost per thousand impressions, together with reach and frequency where those are available. A traffic campaign is measured with link clicks and with the downstream sessions that follow them.

The second is x-ads-creative-brief, which starts from material that has been provided. It directs Claude to extract four things from those provided sources: a supported benefit, a proof point, an action and the offer terms. Claude is then told to draft three distinct hooks, each with one CTA (call to action). When the ad is a video, the skill also asks for sound-off captions, meaning text that carries the message while the audio is muted.